In the teaser skill of the Investment Banking plugin (Anthropic's anthropics/financial-services repository), the company description of an anonymous sell-side teaser runs 2-3 sentences. It says what the company does without naming it. It states the market position with wording such as "a leading provider of..." or "a top-3 player in...". It also gives the company's geography, at the level of a region and not a specific city.